Agent tokens should never be usable as workload authorization grants (beta), the signed JWTs that self-hosted Claude Managed Agents trades at an authorization server. A rollback can open that path: an MCP server could offer an agent token at the authorization server as a grant. To prevent it, make sure that no authorization server's token endpoint or issuer URL appears in `agent_identity.direct.audiences` in the release you're returning to.